A librarian at an engineering firm keeps a short catalogue of the add-ons that staff have asked about for Claude. One request reached her with only a remembered phrase, "Access trusted knowledge", and she needs to know which tool it is, who builds it and where to file it.

The phrase is the tagline of Stack Internal, a plugin listed in the Claude marketplace. Its maker is Stack Exchange, Inc., and the marketplace files it under the category Reference docs. The listing is at https://claude.com/marketplace/plugins/stack-internal, where an "Add to Claude" link opens in a new tab. Her catalogue entry can therefore record four things: the name Stack Internal, the maker Stack Exchange, Inc., the category Reference docs and the tagline "Access trusted knowledge".